**`tools` and `mcp_servers` in a follow-up to a waiting server tool**

The `tools` array of a Claude API follow-up request has to match the earlier one while a server tool is waiting to run, that is, while its call has no result block. For an MCP tool, `mcp_servers` has to match as well. A request that stops defining the tool fails with `was found without a corresponding ... block`, and the message ends with ``but no `<name>` tool was provided`` or `is not available after the last message`. Here `<name>` is the tool's name, such as `web_search`.